**Logging which app started a session, without breaking `set -u`**

*My `post-session` hook on a Claude Code self-hosted runner should record whether a session came from web, desktop, or phone. The script uses `set -u`. Anything to watch for?*

Read `CLAUDE_RUNNER_CLIENT_PLATFORM`, which needs Claude Code v2.1.229 or later. It names the client surface that created the session, with values such as `web_claude_ai`, `desktop_app`, or `ios`. The catch is that the runner leaves it unset when the session has no recorded or recognized surface, so under `set -u` give it an empty default:

```bash
set -u
platform="${CLAUDE_RUNNER_CLIENT_PLATFORM:-}"
```

The `post-session` lifecycle hook runs after the Claude Code child exits. Self-hosted environments are in public beta on Team and Enterprise plans.